**Q: New to Azure. My decoded managed identity token is full of GUIDs. Which ones go in the Anthropic federation rule?**

Three of them. A federation rule, part of Workload Identity Federation for the Claude API, decides which Microsoft Entra tokens can be exchanged. Under `match.claims`, put `oid` (the managed identity's object ID) and `tid` (your tenant ID). For v2.0 tokens, `match.audience` is the client ID of the app registration that represents the Claude API audience, the `<APP_ID>` GUID:

```json
"match": {
  "audience": "<APP_ID>",
  "claims": {
    "oid": "9f8e7d6c-1a2b-3c4d-5e6f-...",
    "tid": "<TENANT_ID>"
  }
}
```

Copy the audience straight from the token's `aud` claim, because the two must be exactly equal. If `ver` reads `1.0`, claim names and values differ from these.